`version`, a string in a Claude Code plugin's `plugin.json` manifest, keeps users on that version until the author changes it. The pin doesn't apply to a plugin with a `command` source, a plugin from a marketplace hosted on claude.ai, or a plugin loaded in place from a marketplace added from a local path. `defaultEnabled` is a separate boolean, `true` by default, that decides whether the plugin starts enabled when the user hasn't set it.

```json
{
  "name": "deploy-tools",
  "version": "1.2.0",
  "defaultEnabled": true
}
```